Thinking block compatibility is wider on Claude Opus 5.6 than on Claude Opus 5.5. A thinking block carries a model's reasoning in the conversation history. Claude Opus 5.6 reads the blocks that Claude Sonnet 5.6, Claude Fable 5.2, and Claude Mythos 5.2 produce, none of which Claude Opus 5.5 can read. When a conversation moves to Claude Opus 5.6 from one of those three models, or from Claude Opus 5.5, its reasoning is kept.